Claude Opus 5.5, Sonnet 5.5 and Sonnet 5.6 are the only models that show progress updates, Claude's status notes between tool calls, on Microsoft Foundry (hosted on Azure). Add Claude Opus 5.6, Fable 5, Fable 5.1 and Fable 5.2 to those three, leave out the Mythos models, and you have the list for Claude Platform on AWS. On both platforms the feature is a Messages API beta.